**Do I have to tag content blocks by hand to get caching?**

*As I understand it, Claude prompt caching means adding markers to specific blocks of the prompt. Is there something simpler?*

Yes: automatic caching, which needs a single field. Put one `cache_control` at the top level of the Messages API request body and leave the content blocks alone. The system then places the cache breakpoint, the point up to which the prompt prefix is cached, on the last cacheable block.

```json
{
  "model": "claude-opus-5-6",
  "max_tokens": 1024,
  "cache_control": { "type": "ephemeral" },
  "messages": [{ "role": "user", "content": "What are the key terms?" }]
}
```

Minimum token thresholds still apply to what gets cached. The top-level field works on all platforms apart from Amazon Bedrock (`bedrock-runtime`).